**Handover memo: the Helm install of our Claude Enterprise MCP tunnel**

You are taking over the MCP tunnel that our Claude Enterprise organization uses. We deployed its tunnel stack on Kubernetes with Helm. Each pod that runs the stack counts as a tunnel client, and the stack's proxy is the part that connects to our MCP servers. These notes sort the work you are most likely to meet.

**Changing how the tunnel is configured.** Configuration consists of chart values and proxy settings. When someone asks for an adjustment, start by finding out which of the two it involves.

**Talking to the network team.** A tunnel's network requirements are a set of hostnames, a set of ports and forward proxy settings. Bring all three to any discussion of a network change. Be careful with the word "proxy": forward proxy settings belong to the network requirements, while proxy settings belong to the tunnel's configuration.

**Identifying a release.** Tunnel releases are listed with a version and a digest. Please write both into the change ticket whenever you plan an upgrade.

**Counting tunnel clients.** A tunnel accepts 4 clients at a time, but run three at most across all clusters and hosts, because a change can add one. Above 4, a client can connect at first and then be refused at a later reconnection.

**Adding routes.** The ceiling is 100 routes on a tunnel, including any for an OAuth authorization server. Past that number, the stack's tunnel client can't connect and none of its routes work.

**Renewing certificates.** Our certificates come from the stack's setup component, so the server certificate lasts 90 days and the Helm chart schedules its renewal. On Docker Compose, the operator would schedule renewal instead.